An exchange coordinator at a university is placing students with partner schools in Dublin, Helsinki, Zurich and Tallinn. Several students have asked whether the AI study helper they use at home will be available during their semester abroad, and she has been replying that they should try it on arrival.

She can give a firmer answer for Claude, since Ireland, Finland, Switzerland and Estonia are all supported. In Western and Northern Europe, Claude can be accessed in Austria, Belgium, Denmark, Estonia, Finland, France, Germany, Iceland, Ireland, Latvia, Liechtenstein, Lithuania, Luxembourg, Monaco, the Netherlands, Norway, Sweden, Switzerland and the United Kingdom. She can add these names to the pre-departure handbook and point students to the Claude Help Center article "Where can I access Claude?" for any other destination.